Months ago, an IT administrator at a logistics firm gave Claude Desktop's local Microsoft 365 connector two write scopes, and set `"*"` to `"allow"` in `toolPolicy`, the per-tool approval setting in the connector's `managedMcpServers` entry. An update is due, and he assumes an unchanged configuration means unchanged abilities.

It doesn't. Claude Desktop 19.9903.0 added write tools under scopes that an entry may already list:

* `Files.ReadWrite.All`: `sharepoint_create_sharing_link`
* `Sites.ReadWrite.All`: `sharepoint_create_list_item`, `sharepoint_update_list_item`, `sharepoint_delete_list_item`

Each device gains these tools when it updates. With his wildcard `"allow"`, Claude would call them in the Claude tab without asking the user. To keep list deletions off, he sets that tool to `"blocked"` before the devices update:

```json
{
  "toolPolicy": {
    "*": "allow",
    "sharepoint_delete_list_item": "blocked"
  }
}
```